A developer on a recipe-recommendation app exports a brand-new admin token, then runs a Python script to register the company's Google Cloud bucket. The script seems to ignore the token. Her shell profile still exports the API key that she uses for daily development.

That leftover variable explains the symptom. When `ANTHROPIC_AUTH_TOKEN` and `ANTHROPIC_API_KEY` are both set, the Anthropic Python SDK sends the API key instead of the access token. The other Anthropic SDKs and the `ant` CLI choose the same way.

Her script sets up customer-owned storage in Enterprise Frontier Safeguards (EFS), a beta feature that keeps a workspace's Sealed Safety Data in your own bucket. Its Admin API requests need an access token with the `org:admin` scope, so she removes the key before running the script:

```bash
unset ANTHROPIC_API_KEY
```

The token in `ANTHROPIC_AUTH_TOKEN` is then the credential that gets sent.